**Q: Some of our people got asked to allow a Bedrock endpoint in Claude Desktop and others never saw a prompt. Same server. Why the difference?**

It depends on how the bootstrap server URL reached each device. Claude Desktop v1.30096.1 (2026-08-13) changed `inferenceBedrockBaseUrl` and `inferenceVertexBaseUrl` in third-party (3P) deployments, but only for users who entered the bootstrap URL themselves, in Settings or a local config file. Those users were asked once to allow a Bedrock or Vertex endpoint delivered by that server before it took effect. It was the same prompt that `inferenceGatewayBaseUrl` already showed.

Managed deployments saw no change. That covers a bootstrap URL set by device management, or this setting:

```
trustBootstrapDelivery: true
```